During a thread about a product launch, account executive Fatima needs two things: her open deals and a meeting time that works for her. Both sit behind her own login, and she wants to know which of her tools Claude can reach from the team's Slack channel.

The rule for personal connectors in Claude Tag (beta), Anthropic's product that adds Claude to a Slack channel, is that whatever she has connected to her Claude account can be accessed in the channel for a request she makes. Anthropic's examples are a user's calendar, drive, assigned accounts on the CRM and staging deploys. If Fatima has connected her calendar and CRM to her Claude account, she can ask @Claude for both in the thread. Anthropic announced the feature on September 24, 2026, rolling out on Team plans with Enterprise to follow.